**New Claude Code cloud sessions hang during setup**

*Every new cloud session sits on the setup script step forever, or sometimes quits with a vague container error. I thought a setup script could take as long as it needs. What's going on?*

It can't run indefinitely. A Claude Code cloud environment's setup script has a time budget of roughly five minutes for building the environment cache.

Both of your symptoms point to that limit. When new sessions stall on the setup script step, or fail with a generic container error before the script finishes, the script is likely going over the budget. Trim it until it reliably finishes in under five minutes, for instance by running independent installs in parallel and removing long retry sleeps.